A teardown script that retires every session and vault it touched looks harmless, but in Claude Managed Agents it can lock resources permanently. The step responsible is `.archive()`. Once it runs on an agent, environment, session, vault or credential, that resource is read-only, and nothing reverses the change, since unarchiving does not exist. Leave sessions and production agents, environments, vaults and memory stores alone during cleanup, and wait for an explicit request from the user before archiving or deleting them.